Fermentation readings at a craft brewery sit in a database that only the brewery's own backend can query. The developer wants a Claude agent to answer "how warm is tank 4?" and wonders where to upload the lookup code.

There is nothing to upload. In Claude Managed Agents this job fits a custom tool, which is client-side: the brewery's application executes it, not Anthropic. The agent carries only the definition:

```json
{
  "type": "custom",
  "name": "read_tank",
  "description": "Read the current temperature of one tank. Changes nothing.",
  "input_schema": {
    "type": "object",
    "properties": { "tank": { "type": "string" } },
    "required": ["tank"]
  },
  "permission_policy": { "type": "auto" }
}
```

When the agent calls it, the session emits an `agent.custom_tool_use` event that holds the inputs. The backend reads the event's `evaluated_permission`, runs the query if the call is allowed, and returns the temperature in a `user.custom_tool_result` event.